Adding the SharedArrayBuffer headers for an embedded Zoom SDK from a Worker takes a few steps. A `fetch` event listener passes the request to a handler, which fetches it and makes a copy with `new Response(response.body, response)`. The handler then uses `headers.set` to give `Cross-Origin-Opener-Policy` the value `same-origin` and `Cross-Origin-Embedder-Policy` the value `require-corp`, and returns the new response. That is the Cloudflare Workers pattern in Web SDK Embedding, a guide in the Zoom plugin for Claude.